# Design note: Claude Desktop on 3P on a mixed fleet behind a Foundry gateway

**Setting.** An organization has Windows, macOS and Linux devices. It deploys Claude Desktop on 3P, meaning Claude Desktop with a third-party inference provider, against Microsoft Foundry through a proxy that it operates. A bootstrap server at `bootstrapUrl` delivers part of the configuration, and the proxy is on a different origin.

**Sign-in flow.** The `inferenceFoundryAuthFlow` value `broker` signs users in through the operating system's identity broker: Web Account Manager on Windows and Company Portal on macOS. It can satisfy Conditional Access device and token-protection policies, and the Entra ID app registration must have the broker's redirect URIs added. Linux has no working broker flow. The design therefore uses `broker` for Windows and macOS and `browser` for Linux, which requires `http://127.0.0.1/callback` on the registration under **Mobile and desktop applications**.

**Proxy address.** One value serves two products. The string given to Claude Code as `ANTHROPIC_FOUNDRY_BASE_URL` is also the correct value for the Claude Desktop key `inferenceFoundryBaseUrl`.

**Delivery channel for the address.** `inferenceFoundryBaseUrl` is origin-pinned: if a bootstrap server supplies a URL whose origin differs from that of `bootstrapUrl`, Claude Desktop discards it. Since the proxy has another origin, the design has two options. Setting `bootstrapOidc` removes the restriction. Otherwise the value can be placed in an MDM profile, the local configuration file or the Enterprise Admin Console, none of which are subject to origin pinning. The design sets it in the Enterprise Admin Console, where the key also needs no user approval, unlike the default for a bootstrap-delivered value.